# Reply to a colleague about refusal handling

Hi Priya,

You asked why the refusal handler misbehaves now that some of our Claude API requests enable Resumable Messages, the beta with the header `resumption-2026-10-08` (provided under our agreement with Anthropic and the Beta Services section of the Service Specific Terms).

For requests that enable the feature, its own fixes replace what other features prescribe for the same stop, so the handler needs to know which kind of request it is looking at.

The 400 in your log is an `invalid_request_error`, and `error.details.error_code` reads `resumption_token_required`. The API returns an error like this when it can't resume a turn, and it doesn't restart the turn for you. Your retry carried a fallback credit token and no resumption token. A fallback credit token originates in a request without Resumable Messages, so leave `resumption` off that retry too.

Your second question was about asking Claude to continue an unfinished turn, without a token, after a refusal. Prepare it like this:

- Begin the new `user` message with one `tool_result` per `tool_use` block, leaving out skipped calls. Because this was a refusal, don't execute the calls. Send error results.
- Delete any `server_tool_use` or `mcp_tool_use` block that lacks a result, unless it is skipped.
- Delete any `connector_text` block with no tool call or `fallback` block after it.
- If Claude should see the cut-off text, end the `assistant` message with a `text` block containing a copy.

Tomás